Spotting a certificate or token that no one can explain on a Claude Enterprise MCP tunnel takes two people. One knows the clusters and hosts: that engineer writes down which certificate authorities (CAs) are expected. The other, an Owner, receives that list, matches it against the entries under **Certificates** on the tunnel's page, and examines the tokens one by one. In the compromise response, this shared task is called **Check each tunnel**.